**Questions educators ask about "AI Fluency for pK–12 educators"**

*Does this Claude Academy course explain why AI gets things wrong?*
It covers the limitations of generative AI, hallucinations and knowledge cutoffs among them. The lesson titled "How AI works" gives learners an interactive next-token simulator to explore, with the goal of a mental model of what today's AI does reliably and what it does not.

*I want better classroom materials from AI. Where is that taught?*
The Description-Discernment loop addresses output quality. It combines two of the four competencies of the course's 4D Framework (Delegation, Description, Discernment and Diligence). Learners use it to create and evaluate differentiated instructional materials, practicing context-rich prompting and critical evaluation as they go.

*What does it say about ethics and student data?*
The other two competencies form the Delegation-Diligence loop, which the course teaches for working ethically with AI. Learners apply it to protect student data, handle data responsibly and navigate ethical gray areas in their teaching practice.

*The basics felt brief. Did I miss something?*
No. Foundational AI Fluency concepts get only light coverage in this course. Learners who want more depth may complete "AI Fluency: Framework & Foundations" and "AI Capabilities and Limitations" before beginning.

*Where did the framework material come from, and how is the course licensed?*
One base for the content is the AI Fluency Framework Practical Summary Document, written by Rick Dakan of Ringling College of Art and Design and Joseph Feller of University College Cork. The course is released under the CC BY-NC-SA 4.0 license and is copyright 2026 Anthropic.